**My update to a Managed Agents agent was rejected with a version conflict. I take it I need to fetch the agent again and use whatever version it reports now?**

Yes, that's the fix. The troubleshooting list in the launch-your-agent Claude Code skill covers the case where an update to a Claude Managed Agents agent is rejected for a version conflict, and it gives two steps. First, re-fetch the agent so that you have its current `version`. Second, retry the update with that current `version` in place of the one you sent before.